**Setting up a Bedrock client for Claude in PHP**

*How do I point the Anthropic PHP SDK at Amazon Bedrock? My AWS credentials are already in environment variables.*

Use `MantleClient`, the SDK's client for Bedrock's Messages-API endpoint. It reads AWS credentials from the environment, and doing so requires the AWS SDK for PHP, so install that package too:

```bash
composer require aws/aws-sdk-php
```

Then construct the client with your region in the `awsRegion` named argument:

```php
use Anthropic\Bedrock\MantleClient;

$client = new MantleClient(awsRegion: 'us-east-1');
```

Note the namespace: the class sits under `Anthropic\Bedrock`. No AWS keys appear in the call, because the environment supplies them.